The **Archived** and **All** filters on the MCP tunnels list in the Claude Console both show tunnels that have been archived. An MCP tunnel on Claude Platform, a research preview feature, routes traffic to MCP servers in a private network, and archiving permanently stops it from accepting connections. Archiving does not erase the tunnel from the Console, though. Setting the list filter to either value keeps the archived entry in view.